Ravi's deployment script sends a stop signal to each runner, waits ten seconds, and sends it again "to be safe". Since he added the repeat, runners vanish abruptly and shutdown steps are left unfinished.

The repeat is the cause. On a Claude Code self-hosted runner (public beta on Team and Enterprise plans), `SIGTERM` starts a graceful shutdown called a drain: the runner waits up to `--drain-wait-sec` for running turns, terminates each session's process tree, and runs the `post-session` hook. A `SIGTERM` that arrives while the runner is already draining force-exits it immediately and skips whatever remains of the drain. Without `--defer-shutdown-max-min`, that is the second `SIGTERM` the runner receives, which matches Ravi's script exactly.

He removes the second signal and waits at least as long as the runner's startup line states, such as `This runner needs up to 80s` at default settings.